Which cell types make up each tissue region? After DestVI deconvolution has written per-spot cell type proportions into `prop_` columns, listed in `prop_cols`, the Bio-Research plugin's scvi-tools skill (anthropics/knowledge-work-plugins) treats Leiden clusters of spots as regions. Grouping `adata_spatial.obs` by `'leiden'` and taking the mean gives one average proportion per cell type per region, which seaborn plots with `annot=True` and `cmap='viridis'`. The skill titles this analysis "Enrichment by Region".

```python
import scanpy as sc
import seaborn as sns

sc.pp.neighbors(adata_spatial)
sc.tl.leiden(adata_spatial, resolution=0.5)
region_props = adata_spatial.obs.groupby('leiden')[prop_cols].mean()
sns.heatmap(region_props.T, annot=True, cmap='viridis')
```